**`can't be written (<code>)` in Claude Code's model default notice**

In Claude Code's "couldn't save it as your default" notice, `can't be written (<code>)` means the write of your model pick to `~/.claude/settings.json` failed, and the parentheses hold the operating system error code. `EROFS`, for example, appears when the file, or the file it links to, sits on a filesystem that refuses writes. The current session uses the picked model, but the default stays unchanged. Make the file writable and switch again. If another tool generates the file, set the `model` key in that tool instead.